**Most async results arrive after expiry: what to do**

An agent on the Claude Messages API may run async tools whose calls usually take longer than the 5 minutes a server-stored conversation survives after its last request. For such an agent, most requests carrying a late result would fail with a 404 and need the whole conversation resent. The recommended choice is to send ordinary requests holding the full conversation and skip the stored copy. Concretely, leave out the `thread` field, which is what turns on the message threads beta (`message-threads-2026-08-12`).